The `view` command of the Claude API's text editor tool (`text_editor_20250728`) reads from the filesystem. It takes a `path` and an optional `view_range`. Given a file, it returns the contents, and given a directory, it returns a listing. The amount of text that `view` returns can be capped with the optional `max_characters` field on the tool declaration. The number below is only an example value:

```json
{"type": "text_editor_20250728", "name": "str_replace_based_edit_tool", "max_characters": 10000}
```